`UserMessageParam` and `AssistantMessageParam` are the message types for a non-beta conversation with Claude in the Anthropic C# SDK. They are declared in `Anthropic.Models.Messages`, together with `Model` and the content types `ContentBlock` and `TextBlock`. All five are non-beta types, meant for calls through `client.Messages.*`, and a single directive imports them:

```csharp
using Anthropic.Models.Messages;
// Model, UserMessageParam, AssistantMessageParam, ContentBlock, TextBlock
```